**Changing some fields of a webhook endpoint in the Claude API**

Changing one field of an organization webhook endpoint does not require resending the others, because the Claude API alters only the fields that the request includes. The call that behaves this way is a `POST` to the endpoint's own path, with its ID filled in for the placeholder:

```
POST /v1/organizations/webhooks/{webhook_endpoint_id}
```

In the beta organization Webhooks API, this operation is named Update Organization Webhook Endpoint.